**Handing off follow-up work after an AI impact assessment**

An AI impact assessment can show that other reviews are required, such as a privacy impact assessment (PIA) or a vendor review. Flags for those handoffs are raised if needed and delivered next to two other items, a conditions list and the assessment document. Together the three form the output of `aia-generation`, the impact assessment skill in Anthropic's ai-governance-legal plugin from the claude-for-legal repository.